On Team and Enterprise plans, the person creating a classic Claude project decides who can see it. If the project should be open to the whole organization for viewing and use, and administrators have enabled this, the setting to choose is "Share with your broader organization." If access should be limited to the creator plus invited members, the matching visibility setting is "Keep it private."